**An application's duty when reasoning and tool calls are mixed**

Consider a travel planner on the Claude API that looks up a flight with a single tool call, or a flight, a hotel and the weather with several. Either design can run with adaptive thinking. In both, the developer has to make sure that the application returns Claude's thinking blocks (the blocks that carry its reasoning) in the correct way. Anthropic demonstrates that step in the Claude Platform cookbook entry titled "Use thinking with tools."